**Where's the read-only flag for Git hosts?** I want agents in self-hosted Claude Managed Agents to answer questions about our code and never push anything.

Read-only access comes from leaving a setting out. In the server's settings file, list the host under `git.allowed_hostnames` and omit `git.allowed_push_refs`, the setting that names the branches agents can push to:

```yaml
git:
  allowed_hostnames:
    - github.com
```

After you apply the change, sessions can clone from GitHub, but agents have no branches that they can push to. If you later add `allowed_push_refs`, remember that agents can force push to every branch it covers, which can erase history, and that only the Git host can block a force push.